Lena inherited a PHP storefront whose product-description generator is pinned to Anthropic PHP SDK 0.20.0. Her manager asked her to try newer Claude models, and she needed to know how far to upgrade.

Each model was added in a specific release of the SDK:

| Model | Version | Date |
|---|---|---|
| `claude-opus-4-7` | 0.16.0 | 2026-04-16 |
| `claude-opus-4-8` | 0.25.0 | 2026-05-28 |
| `claude-mythos-5`, `claude-fable-5` | 0.28.0 | 2026-06-09 |
| `claude-sonnet-5` | 0.33.0 | 2026-06-30 |
| `claude-opus-5` | 0.40.0 | 2026-07-24 |

Her 0.20.0 install already includes `claude-opus-4-7`. SDK support for `claude-sonnet-5` begins at 0.33.0, and 0.40.0 or later covers every model in the table. If the generator still calls Claude Opus 4.1, she should also know that version 0.26.0 (2026-06-05) marked that model as deprecated.